**Signing the gateway in to an IdP without a client secret**

If your identity provider expects an OAuth client to present a certificate rather than a secret, as Microsoft Entra does with certificate credentials, the Claude apps gateway can authenticate that way on Claude Code v2.1.284 or later on the gateway server. Remove `client_secret` from the `oidc` section of `gateway.yaml`, because keeping it alongside this method stops the gateway from starting. The setting that selects the method is `token_endpoint_auth_method: private_key_jwt`.